The map made by the /where-things-live skill in Claude for Nonprofits lists each kind of record an organization has and where it is kept. After the map is saved to memory, the other skills in the Claude Cowork plugin check it before asking the user where a record is. Claude therefore knows where to look on future tasks. The map carries over to later chats only when memory is turned on, and the setup calls for a task that runs in the cloud.